**I've been reading through the Pitch Agent managed-agent template in anthropics/financial-services, and I assumed the work is divided among several workers mainly to fence off untrusted input. Is that the reasoning?**

Not mainly. The Pitch Agent README describes a task-decomposition split, meaning the job is broken into pieces that go to separate leaf workers. It says this split is less about untrusted inputs, because the data comes from the CapIQ and Daloopa MCPs, and more about parallelism and artifact isolation.

You can see the isolation goal in how tools are assigned. Of the three leaf workers, `researcher`, `modeler` and `deck-writer`, only `deck-writer` holds `Write`. The wording is "less about" untrusted inputs, so it states an emphasis and doesn't say that input trust plays no part.